**Q: My worker session in Claude Code posts progress to my main session constantly, and some messages get reported as dropped at the inbox. I figured I'd just have Claude send them again immediately. Right approach?**

No. Treat the dropped messages as never seen by the recipient, but skip the instant resend. Claude Code itself informs Claude that the recipient didn't get them and instructs it to fold whatever still matters into a single later message. For a setup like yours, where sessions on one machine trade frequent updates, ask Claude to send fewer and larger cross-session messages. One report when the worker session finishes its task is a good pattern, for example: "Send the main session one report when you finish, not an update after each step."